**Seeing when Claude for Apple Watch was switched on or off**

Claude for Apple Watch can be turned on or off for a whole organization through an organization setting. To find a change to it, list activities from Anthropic's Compliance API with `GET /v1/compliance/activities` and inspect the `ClaudeOrganizationSettingsUpdated` activities. The states before and after arrive in `previous_value` and `current_value` as booleans, though either may be null or absent. The update to match on is `claude_for_apple_watch_enabled`.